**Data retention for Claude Fable 5.1 and Claude Mythos 5.1**

Claude Fable 5.1 (`claude-fable-5-1`) and Claude Mythos 5.1 (`claude-mythos-5-1`), both launched on September 1, 2026, require 30-day data retention. The requirement is the same one that applies to Claude Fable 5. As a result, neither model is available under zero data retention, with a single exception: cases that Anthropic has expressly authorized.